**Q: Headline numbers in Anthropic's Decagon case study?**

There are two. The case study, titled "Decagon delivers white-glove customer service at scale with Claude," opens with a 70% reduction in over-inferencing rates and 98% positive developer feedback on AI comments. Decagon is a software platform for customer support whose AI agents are built with Claude. The 70% figure is repeated in the list of what Decagon achieved with Claude, while the 98% positive developer feedback figure appears only among the headline statistics, with no further explanation of how it was measured.